Code Mode in Claude Code 2.1.329 became stricter in one respect and looser in another. It now refuses a script's read of a line range over 256 MiB, since a read that large could use gigabytes of memory. It also runs a script that declares its own `log`, `preview` or `sleep`, something it used to refuse.